"Push-based" describes a Claude ticket routing integration that runs on webhooks. The support ticket system triggers your code by sending a webhook event to your routing service. That service then classifies the intent of the ticket and routes it. Compared with the pull-based alternative, where your code retrieves tickets on a schedule, the push-based design is more web-scalable. It also carries a requirement: you have to expose a public endpoint.